**Is the rule alone enough in my federation profile file?** I figured the Anthropic Terraform provider could work out everything else from the federation rule, so that's all I planned to put in the JSON.

The rule is one of four things that the file must name. A federation profile, the JSON file a pipeline uses to authenticate to the Claude API through Workload Identity Federation, names the federation rule, the service account, the organization, and the file that holds the workload's identity token. A further setting depends on the rule's reach. When the rule covers all workspaces, or more than one, the profile file's `workspace_id` setting says which workspace to use. Save the result as `configs/<name>.json` in the configuration directory and set `ANTHROPIC_PROFILE` to `<name>`.